**A blank page after selecting "Accept" in Microsoft Entra**

A blank browser page can appear after a Microsoft Entra tenant admin selects "Accept" at the address below, and it is expected behavior. The admin reaches that prompt by putting the tenant ID or domain in place of `{organization}`:

```
https://login.microsoftonline.com/{organization}/adminconsent?client_id=bb747f0e-002b-4882-9960-916fe00a2b90
```

Accepting at this address grants admin consent for Claude for Intune, Anthropic's managed iOS app for organizations that use Microsoft Intune. Every organization needs this consent before its employees can sign in.